# Handover notes: what a fixed thinking budget leaves behind

You are inheriting a contract-summary service that calls Claude Opus 5.6 through the Claude Messages API. An older branch still sets `budget_tokens`, a fixed token budget for thinking. These notes cover what to do with it.

**The budget has no slot in the new request.** With adaptive thinking, Claude decides per request whether to reason and for how long, and the setting accepts no `budget_tokens`. The old branch therefore can't be merged unchanged. Anthropic's extended thinking migration guide describes the move. The target request is this one (Python SDK):

```python
response = client.messages.create(
    model="claude-opus-5-6",
    max_tokens=16000,
    thinking={"type": "adaptive"},
    messages=[{"role": "user", "content": prompt}],
)
```

**Effort is the control to reach for.** Effort has five levels, `low`, `medium`, `high`, `xhigh` and `max`, which set how often and how deeply Claude thinks. The levels are calibrated, so adjust them before you start rewording prompts. None of them guarantees a thinking block.

**Watch the output ceiling.** Once effort is `high` or above, a response is more likely to use up the whole of `max_tokens`. If you raise effort, check that the limit still has headroom.

**Long sessions drift.** Thinking per request tends to fall as a conversation gets longer. When a user asks something difficult late in a session, steer that turn from the prompt, for instance by closing the user message with `Please think hard before responding.`

**Spend is now observed, not assigned.** Each response reports its reasoning count at `usage.output_tokens_details.thinking_tokens`:

```json
{"usage": {"output_tokens": 505, "output_tokens_details": {"thinking_tokens": 163}}}
```

Log that field next to `output_tokens`.